**Decision guide: matching a need to a Claude Code 2.1.318 feature**

Each need below points to something that Claude Code 2.1.318 added or changed on November 4, 2026, along with the condition under which it applies.

**You want AWS costs attributed to each developer, or you need a role in another AWS account.** If your traffic goes through the Claude apps gateway, use `assume_role`. The release added it on `mantle` upstreams for both purposes.

**Your mod runs a quick side job and the session's effort is higher than the job needs.** Set the `effort` option that was added to `$.model.fork`. The job can run at `low` regardless of the session's effort, and the result shows which effort was sent.

**You want a cloud session for work that belongs to no repository.** Choose No repository. The option was added for cloud sessions on an Anthropic-hosted environment.

**You are creating an agent with `/claude-api managed-agents-onboard` and must pick a permission policy.** The release made `auto` ("Judge risky actions") the default for the new agent's built-in tools and for a quickstart template's MCP tools, in line with the Claude Console. Keep that default, or say "run without asking" to opt out.

**You are delegating a slow shell command to a background subagent and worry about the prompt cache.** The release addressed this on all providers. A background subagent moves the command to the background once 3 minutes have passed, so that the cache doesn't expire while it runs.